A developer at a seed-catalog company has been told that a role for calling Claude already exists in the company's AWS account, yet nobody has said what her own account needs in order to use it.

The setup is Bedrock service role authentication, the recommended path for Claude in Amazon Bedrock, using AWS-managed keys for the most secure, long-lived access. It splits into two jobs. The AWS administrator provisions the service role and grants developers this permission on the service role's ARN:

```
iam:PassRole
```

So her request to the admin is specific: `iam:PassRole` on that role's ARN. Once she has it, she calls the API and Bedrock assumes the service role on her behalf. How to associate the role with her requests is described in AWS's Amazon Bedrock documentation.